`service.name` is the OpenTelemetry resource attribute that your observability backend uses to label the spans coming from your process, including those emitted by the `anthropic` Python SDK. You set it on the `TracerProvider`. It does not relabel the spans that the Claude API emits on Anthropic's side, which arrive as "claude-platform". Those server-side spans exist on the Claude API only and reach your backend through a destination registered in the Console. Both kinds of span are in beta, so names and attributes can change between versions.

```python
from opentelemetry.sdk.resources import Resource
from opentelemetry.sdk.trace import TracerProvider

provider = TracerProvider(resource=Resource.create({"service.name": "otel-cookbook"}))
```